Before an admin adds Claude as an application in the Entra Admin Center or enters any SAML values, the organization's domain has to be verified on the Claude side. That check takes place in Claude's Identity and access settings. Whether the account is a Team plan, an Enterprise plan, or a Console organization, this step, domain verification, comes ahead of configuring Microsoft Entra ID single sign-on (SSO) for Claude.